**Recognizing a 403 or 404 in a cloud session**

Three symptoms can share one cause in an Anthropic-hosted Claude Code cloud session with **Limited** or **None** network access. The first is an HTTP 404 on a file upload or download. The second is a Managed Agents error beginning `The organization that sent this request is not allowed from this sandbox` or `Requests sent from a sandbox with restricted network access`. The third is HTTP 403 with `Access restricted by network policy. Contact IT Administrator.`, which most affected API key requests get. From the week of December 14, 2026, these are how blocked calls made with another organization's credential fail.